The dossier template in binder-gauntlet, a skill in Anthropic's life-sciences GitHub repository for designing and checking de novo miniprotein binders, sets out how a design run is reported. The deliverable has two parts: a markdown dossier and a per-design CSV. Three writing rules apply throughout. The author writes for a reviewer who did not watch the work, puts numbers for controls beside numbers for designs, and closes every section with a statement of what it does NOT establish.